With a limited budget for depositions and written requests, a litigation manager at a manufacturer needs to decide whom to question and whose files to collect first.

The `/claim-chart` skill, part of the Litigation Counsel plugin in Anthropic's claude-for-legal repository, addresses this when she says the case is in discovery. Its civil element chart gives every element of the claim a state, and two states mark missing proof: `gap` and `needs-discovery`. At the discovery phase, the skill asks what discovery is needed for each element in one of those states. It breaks the question into four parts: which witnesses, which document custodians, which interrogatories, and which requests for admission (RFAs). The discovery plan is therefore tied to the specific elements that still lack evidence, one row at a time.